A shopper who needs something to wear to a first job interview or a beach wedding can describe that need on JCrew.com and receive complete looks taken from J.Crew's own photo shoots. Further refinement is possible after the first answer, which Anthropic's article of November 12, 2026 calls "a visual conversation." The AI stylist doing this, built with Claude, is J.Crew's Style Advisor.